**Do per-tool entries with no policy track the toolset's default as it changes, like inheritance?**

They don't behave like live inheritance. In Claude Managed Agents on Amazon Bedrock (beta), when you send a toolset, a `configs` entry that has no policy is saved with the toolset's policy from that same request. From then on the entry holds a policy of its own.

Suppose you create an agent with an `auto` toolset and an entry without a policy. The entry is saved with `auto`. Later you read the agent, change the toolset's `default_config.permission_policy` to `{"type": "always_ask"}`, and send the entry back as you read it. The entry keeps `auto`, and since an entry's policy overrides its toolset's, that tool isn't moved to `always_ask`. Set `always_ask` on the entry explicitly to require approval.